One 3K-token prompt gives opposite results across Claude models. Opus 4.6 and Haiku 4.5 silently leave it uncached, whereas Sonnet 4.6, Opus 4.8 and Claude Opus 5 cache it. Likewise, a 700-token prefix that Opus 4.8 ignores creates an entry on Claude Opus 5 with the code untouched, because the threshold drops from 1024 to 512 tokens. That threshold is prompt caching's minimum cacheable prefix, and it doesn't move in a single direction from one model generation to the next.